# Worked Example: Two Files, One Shell Command, One Rewind in Claude Code

This example shows how Claude Code's `/rewind` command treats changes that Bash commands make. A checkpoint is a restore point for the files Claude edits, and each prompt that starts a turn creates one.

**Prompt 1.** You ask Claude to rename a function. Claude changes `app.py` with its file editing tools.

**Prompt 2.** You ask Claude to run the project's formatter. Claude runs it as a Bash command, and the formatter rewrites both `app.py` and `utils.py`. Claude has never edited `utils.py` with its file editing tools in this conversation.

You dislike the formatting and run `/rewind`.

**What the menu shows.** Prompt 2 lists file changes even though Claude only ran a shell command during it. Under each prompt, the rewind menu counts changes to files Claude had already edited, no matter what produced them. `app.py` qualifies because of prompt 1.

**What Restore code does at prompt 2.**

| File | History | Result |
|---|---|---|
| `app.py` | Edited by Claude's file editing tools, then changed by Bash | The formatter's changes are undone |
| `utils.py` | Changed only by Bash | Not tracked, so it keeps the formatter's changes |

The order of events explains the difference. After Claude has edited a file with its file editing tools in your conversation, `/rewind` also reverses what later Bash commands do to that file. A file touched by Bash alone never enters tracking.

**Finishing the job.** To revert `utils.py`, use version control, such as Git.